**I like how my deck moves between slides when I play it in Claude Slides. Which download keeps those transitions?**

Choose Web page (.html) under Download. That file plays in a browser the same way the Present option does, where Present is the Claude Slides feature that runs the deck full screen from inside Claude. The .html version keeps the slide transitions.

PowerPoint is the wrong choice if transitions matter to you, since they are left out of a Claude Slides deck downloaded as PowerPoint. When the recipient only needs to watch the deck and can't open your share link, the web page gives them the playback you saw.